## Page output in `browser_toolset_20260801` is untrusted

`browser_toolset_20260801`, the beta browser toolset in the Anthropic TypeScript SDK, brings back content that web pages control. Treat all of it as untrusted, including titles, URLs, file names and downloaded files. Never execute it, store it as trusted or forward it unchecked. URLs are not redacted either: they reach both the model and the `confirm` approval callback in full, with any credentials and `data:` bodies that they contain.